Every Monday, a finance operations analyst named Lucía gets an agent-written report on software prices, and every Monday it repeats the same static list. To see what moved, she compares it with last week's copy by hand.

A memory store in Claude Managed Agents removes that step. It is a store the agent reads before starting and writes to when done. Before a run, the agent checks what it found last week; afterwards, it stores what changed. The next report can then say "compute costs are 15% lower since last week."

The same mechanism helps her colleagues on call. An incident agent can check past incidents in its memory store and flag that an alert looks like a DNS resolution issue from two weeks ago caused by a misconfigured TTL, rather than diagnosing from scratch.